Asked to review an unfamiliar project, an orchestrating agent does not yet know which components exist or which questions deserve their own subtask. In Anthropic's orchestration mode example (Python SDK, Claude API), `claude-opus-5-6` is advised to look around by itself first and build the work-list from what it discovers. Only afterward does it hand the items to parallel agents through the custom `Workflow` tool. That tool's description names this scout-then-fan-out sequence "hybrid" and offers it as a useful default.